**Q: What does "eligible" mean when I'm splitting workspaces for customer ZDR? Is it whoever we think qualifies?**

A: Not on the path where end customers apply to Anthropic directly for zero data retention (ZDR). There, an end customer counts as eligible only after Anthropic has approved it. As the vendor on Claude Platform, you run two workspaces. One has ZDR and carries traffic from approved end customers. The other has 30-day retention and carries traffic from all the rest. An end customer that looks like a sure thing but hasn't been approved yet belongs in the second group: send all of its requests to the models your terms cover through the 30-day-retention workspace until Anthropic approves it.